**Q: I assumed a Claude project's uploads could never go past the context window. Do I have to trim files when I get close?**

On a paid Claude plan, getting close to that limit triggers a change in how the project works. When project knowledge (the documents, text files and code snippets uploaded to the project) approaches the context window limit, Claude automatically enables RAG mode, which expands the project's capacity. RAG stands for retrieval augmented generation.

You don't switch this on yourself, since Claude enables it automatically as the knowledge base nears the limit. The condition to keep in mind is the plan: this automatic expansion is for paid Claude plans. Projects themselves are available on free accounts too, but the RAG expansion is tied to using a paid plan.